Fatima's team hosts its code on GitLab. She runs a review in Claude Code with `/code-review --comment !123`, expecting the findings on merge request 123, but they show up in her terminal and she ends up pasting them across by hand.

The likely missing piece is GitLab's command-line tool. When you pass `--comment` for a GitLab merge request, Claude Code posts the findings through the `glab` CLI, as a single note on the merge request. When `glab` isn't installed, Claude prints the findings in the terminal instead, which matches what Fatima saw.

She should check two things: that `glab` is installed on the machine, and that Claude Code is v2.1.257 or later, the version this posting requires. Then she can run the same command again.